The workshop kit in AI Fluency for pK-12 Train the Trainer, a Claude Academy course for pK–12 educators, is built around the 4D Framework. The framework has four parts: Delegation, Description, Discernment, and Diligence. The kit's deck, facilitator guide, and grade-band exercises are all grounded in these four Ds.